**Three gaps in the data, compared: how the alts-brief skill continues**

The alts-brief skill, part of Anthropic's Claude for Financial Advisors plugin, reads a portfolio platform for a household's liquid assets, cash and investment policy statement (IPS) target, and can also search the firm's document store. Each can fall short in a different way, and in each case the skill has Claude go on to the brief.

| Situation | What the skill instructs Claude to do | What the brief shows |
|---|---|---|
| Reads for Orion Connect, Addepar and Envestnet all return `NOT CONNECTED` | Say so, then offer the manual fallback: paste, upload or skip | Liquid and IPS figures marked "— pending [source]" |
| The portfolio system runs reports but returns no holdings | Take at most the household's current value from it | Cash and the IPS target "not available" from it; the "For the advisor" part asks the advisor for both |
| No document store is connected, or a search finds nothing | Say so in one line and continue | The brief is never blocked or delayed |

The first two rows use different markers because they describe different conditions. "— pending [source]" means that nothing has answered for the figure yet, and [source] names what would supply it, which in the first row is a platform not yet connected. "not available" means that a platform answered and does not hold the field or did not state it, with its reason given on a line under the table.

Document search is additive. When the store is connected, the skill offers to look there for the household's capital call notices, subscription agreements, K-1s and quarterly letters, since those often carry terms and dates that the platforms don't expose.